Priya maintains the booking system for a chain of climbing gyms and is the only developer on staff. Before she merges a change, she wants a second reading that follows a fixed method, since nobody sits next to her to give one.

The code-review skill in Anthropic's Engineering plugin is written for this job. It is defined in `engineering/skills/code-review/SKILL.md` in the GitHub repository anthropics/knowledge-work-plugins, and it reviews code changes with a structured lens on four dimensions: security, performance, correctness and maintainability. Each dimension has its own list of things to check.

The plugin is primarily designed for Cowork, Anthropic's agentic desktop application, and it also works in Claude Code. Priya installs it with two commands:

```bash
claude plugin marketplace add anthropics/knowledge-work-plugins
claude plugin install engineering@knowledge-work-plugins
```